`workspace_uuid` identifies, in UUID format, the workspace that accessed content belongs to on an `anthropic_access` activity, the Access Transparency event in the Compliance API Activity Feed. It is present when the access was scoped to a workspace and absent otherwise. The field is not one of the leaf fields of the transparency log (beta), the organization's append-only, signed record of these events, so an inclusion proof does not cover it.